**Showing Claude.ai rate limit usage in the Claude Code status line**

How much of a Claude.ai rate limit has been used, and when it resets, became available to Claude Code statusline scripts on March 19, 2026. The share used is given as `used_percentage` and the reset time as `resets_at`, for both the 5-hour and the 7-day windows. A script finds these values in the `rate_limits` field, introduced in version 2.1.80.